A brewery's batch-planning agent sometimes nudges Claude to double-check tank capacity. Its developer has two doubts: where in a tool loop does a one-turn nudge go, and can it be deleted once it has done its job?

On the Claude API, the nudge is a `role: "system"` message with `clear_at: "next_user_message"`, sent with the beta header `mid-conversation-system-clear-at-2026-08-21`. Place it after the user message that carries the `tool_result` blocks. When the following user message arrives, the API clears it, even if that message holds nothing except more `tool_result` blocks.

Clearing means only that Claude stops reading the reminder. It must remain in `messages`, word for word, on every later request. On models with preserved thinking, deleting or rewording it invalidates the thinking that came after it, and the request can get a 400 error. The one exception is a reminder holding something that must be removed, such as a secret.